The platform behind etoro's internal agents was built by one engineer pair-programming with Claude, according to Anthropic's case study. That engineer took it from the first line of code to company-wide production in ten weeks, and at peak shipped ten releases in nineteen days. The case study says that before Claude, the same work would have taken years.